**`hard_deny` in Claude Desktop on 3P Auto mode rules**

The `hard_deny` list in `autoModeRules` is for what a user shouldn't allow after one block by the Auto mode safety classifier. In Claude Desktop 19.39161.1 or later, once the classifier blocks a command in a Code session, Claude Code usually asks the user, who can allow it, and this includes commands blocked by your `soft_deny` rule. For a command blocked by your `hard_deny` rule, Claude Code doesn't ask. The exception comes after repeated blocks, when it asks about any blocked call.